Intersecting boxes and entry boxes that are too short are the two problems that the research-agent PDF skill in the anthropics/claude-agent-sdk-demos repository tests for automatically when filling a form without fillable fields. The test is the first part of Step 3 in FORMS.md, the required validation step, and it examines `fields.json`, where the boxes are defined. Any reported error calls for another analysis of the affected fields and adjusted boxes, repeated until none are left. The script that does the test is `check_bounding_boxes.py`:

```
python scripts/check_bounding_boxes.py <JSON file>
```